For Claude Cowork to fill an ASC 606 intake sheet from signed contracts, it needs the contracts, the template and the policy together. An example is a folder named Revenue / Intake / 2026-W17 holding Northwind-MSA-executed.pdf, Helio-order-form-3.pdf, revrec-intake-template.xlsx and asc606-policy.md. After going through every contract, Claude saves the filled-in sheet and its list of exceptions alongside those files. Gathering the files this way and pointing Claude at them is called setting the working folder.